Hoping to pull the repository owner out of each identity token and keep it under a short label, Viktor added a small map of expressions to his Claude API access rule. The request now returns 400.

The field he used is `attributes` in Create Federation Rule (`POST /v1/organizations/federation_rules`). It is meant for CEL expressions in the form `{name: expr}` that extract named values from claims, but it is not yet supported. Any non-empty value is rejected with 400, including this one:

```json
{"attributes": {"owner": "claims.repository_owner"}}
```

Viktor removes the field, which is optional. He also drops the code that read it back, since `attributes` is always null on the returned `FederationRule` object. CEL does work in `match.condition`, where a boolean expression over `claims` helps decide whether the rule applies.